A tutoring marketplace runs a browser agent for each tutor from one server process. The developer plans to build the approval function once at startup and share it among all sessions.

Sharing would pool approvals. In Anthropic's example for the Claude SDK browser toolset (beta), the set of granted approvals lives inside a factory, `make_confirm()` in Python and `makeConfirm()` in TypeScript. Each call to the factory returns a `confirm` callable that starts with no approvals, so one shared callable would carry one tutor's "yes" to another.

```typescript
const makeConfirm = () => {
  const granted = new Set<string>(); // empty for each factory call
  return async (ctx: BetaConfirmContext): Promise<boolean> => {
    return decide(ctx, granted); // the app's ask-and-remember logic
  };
};

// once per tutor; MyBrowser is the app's driver class
const browser = new MyBrowser(backend, { confirm: makeConfirm(), urlPolicy });
```

The rule is one factory call for each toolset, and a separate toolset for each user.